**Q: If I have Claude change an input in my valuation model, will it break my formulas?**

Claude for Excel, the add-in that brings Claude into Excel on Pro, Max, Team, and Enterprise plans, updates cell values while keeping formula relationships intact. Cells that depend on the changed value, the downstream cells, recompute correctly.

You can ask for a single change: "Change the discount rate to 8% and update dependent calculations." You can also move an assumption and ask about the result: "Flex the growth rate from 5% to 10% and show me the impact on terminal value."

Review the changes before you finalize the workbook. Claude for Excel is not recommended for audit-critical calculations without verification.